**Why a profile per project won't link**

An architecture spec-checking product separates usage by building project, and its developer sketches a plan: make a customer record for each project, and have the firm's single Claude organization pay for all of them.

That design doesn't fit Linked billing, the Claude API beta in which a customer's organization pays for requests from a developer's OAuth app. The customer record here is a user profile, kept in the developer's organization, and inside one app the pairing is strictly one-to-one. The firm's organization can link to just one profile. The reverse also holds: a profile can't link to two organizations. The product therefore needs a single profile for that firm's organization, whatever the number of projects. Work out which profile represents which organization before linking the first customer.